A platform engineer at a game studio is building a small internal dashboard that shows how Claude Code settings are handed out across the studio's teams. He is about to ask the IT administrator for a key and needs to say exactly what kind, so that he does not have to file a second ticket.

The dashboard will call the Claude API endpoint Get Claude Code Managed Settings Configuration, `GET /v1/organizations/claude_code/managed_settings/configuration`. The credential it accepts is an organization-level Admin API key that carries the `read:claude_code_managed_settings` scope, so that is what the ticket should request. He passes the key as a bearer token:

```bash
-H "Authorization: Bearer $ANTHROPIC_API_KEY"
```

The right key is not the only condition. This endpoint is part of the Claude Code Managed Settings API, a beta available only to Claude Enterprise organizations, and each request must also send `anthropic-beta: ce-claude-code-managed-settings-2026-10-06`.